Tax season is over, so an accounting-software vendor paused its deadline-reminder agent on Tuesday and archived a retired one on Wednesday. On Friday, an engineer has to roll the self-hosted Claude Managed Agents server back to Monday's backup.

Monday's backup predates both changes. Those agents are scheduled deployments, which start a new session at set times, and restoring a backup undoes the pauses and archives made after it was taken. Once a server starts, both schedules could begin starting sessions again, and customers might get reminders for deadlines that have passed.

Order matters here: restore the backup, pause the restored schedules, and only then start a server. When deciding later which ones to resume, keep in mind that only a deployment's creator can unpause it, while an administrator can pause or archive anyone's.